Claude Opus 5.5 costs $4 per million input tokens and $20 per million output tokens. Input tokens are the text sent to the model, and output tokens are the text that it generates. Anthropic set both rates 20% below the corresponding prices for Claude Opus 5. At these rates, one million input tokens plus one million output tokens on Opus 5.5 come to $24.